**`--depth` and pre-warmed clones**

`--depth` should be left off when you build a pre-warmed clone, the clone you supply in advance to a runner in a Claude Code self-hosted environment (public beta on Team and Enterprise plans). `--single-branch` is fine either way. When the runner fetches into a clone that has an `origin` remote, it never passes `--depth`, and setting `CLAUDE_RUNNER_FETCH_DEPTH` doesn't change that. A full clone means each session downloads only the commits that the clone is missing. A shallow clone means a session on a branch that forked before the clone's oldest commit downloads the entire history of that branch.